**What to do when an image flag stops a Claude response**

On individual and Team plans, Claude Opus 5.6 and Claude Sonnet 5.6 stop a response if an automated check flags an image in it. A user who wants to continue can edit their message and try again. Because these checks sometimes get things wrong, a user may also want to help Anthropic make them better, and the way to do that is the "Send feedback" option.